**Linking an application to an existing Ankra platform service**

An application on Ankra might depend on an internal API, a database, the Harbor container registry or the LiteLLM gateway for language models. When that service is already in place on the platform, the application can be connected to it and to its secrets. The Ankra plugin in the Claude marketplace offers a slash command for the job, `/ankra-connect-app`.